**Pointing the assistant at the right project**

Nadia, a physics teacher who writes small simulations for her classes, has installed an AI coding tool but does not know how to tell it which folder holds her pendulum program. She is looking for an "open project" menu.

With the Claude Code CLI, she starts the session from the project directory itself. She changes into that directory in her terminal and runs `claude`:

```bash
cd /path/to/your/project
claude
```

She replaces `/path/to/your/project` with the path to the project that she wants to work on. On first use, Claude Code prompts her to log in. The Claude Code prompt then appears, with the version, the current model and the working directory shown above it. A glance at the working directory tells Nadia whether she started in the correct folder.